**Q: What deliverable should I demand from the subagent that reads my Claude app's eval failures? A report, a ranked list, a rewritten prompt?**

Ask for exactly one concrete change to the artifact you are iterating on (a system prompt or skill file, for example), written as a unified diff. In eval hill-climbing this subagent is called the analyzer. It names the single behavior that most often costs the round's target metric and aims the diff at that behavior. Wording along these lines works:

> Name the single behavior that most often costs `<metric>`, and propose **one** concrete change to the artifact as a unified diff.

The diff may edit several places, but every hunk must serve that one behavior. A hunk that addresses a different problem does not belong in it.